A credential in a Claude Tag Bundle is what you add when Claude must call a service that needs a key or password. It takes the place of a domain entry, the rule that allows or blocks requests to named hosts. Once a credential matches a request, that request needs no domain entry as well. The Claude Tag API, which is in beta, is open to Claude Enterprise organizations only.